**Tracker and plan compared: two outputs of the international-expansion skill**

The international-expansion skill in Anthropic's claude-for-legal employment-legal plugin ends its workflow with two products, a YAML tracker (Step 5) and a markdown plan (Step 6). Both begin with the work-product header set in the plugin configuration.

| | Tracker | Plan |
|---|---|---|
| Format | YAML file | Markdown document |
| Identifies the country by | `country` and `country_slug` (lowercase-hyphenated) | Title "International Expansion: [Country] — [Date]" |
| Dates | `kickoff_date`, and `first_hire_target` as an ISO date or "TBD" | First hire target line |
| Scale | `headcount_12mo` and `roles` | 12-month headcount and roles lines |
| Open work | `open_items` entries | Table with number, item, owner and status |

The plan also prints the tracker's path near the top, and it has two sections that come before its table: "EOR vs. Entity", where EOR means employer of record, and "Who needs to be looped in — and what to ask them".

Open items carry more detail in the tracker than in the plan's table. There each one has a `category`, drawn from structure, tax, finance, hr, outside-counsel or compliance, and the table has no column for it. The tracker's `status` field accepts open, in-progress, done or blocked.

The plan's final line covers what happens after kickoff. It tells the user to run `/employment-legal:expansion-update [country]` to update status as items close.